**Why am I getting a trust prompt when I add a second folder to my session?**

Claude Code 2.1.326 introduced that. In local terminal sessions, both the `--add-dir` flag and the `/add-dir` slash command show the trust prompt when they point at a folder you have not trusted yet. So adding an unfamiliar directory, whether at launch with the flag or mid-session with the command, asks you to confirm that you trust it. Background launches are handled more strictly: `claude --bg` refuses a folder that hasn't been trusted. The prompt concerns only folders that you have not yet trusted.